Mei, a computer science student, learns fastest by copying something that already runs and then changing it. For her first Claude Code plugin she would rather start from finished samples than from an empty folder.

The skills in the plugin-dev plugin come with working examples:

- **hook-development**: 3 complete hook scripts (bash, write validation, context loading)
- **mcp-integration**: 3 Model Context Protocol server configurations (stdio, SSE, HTTP)
- **plugin-structure**: 3 plugin layouts (minimal, standard, advanced)
- **plugin-settings**: 3 examples (a read-settings hook, a create-settings command, templates)
- **command-development**: 10 complete command examples, including review, test, deploy and docs

Since her project is a plugin with one slash command for running tests, Mei can take the minimal layout from plugin-structure and adapt the test example from command-development, the skill with the most examples on this list.